An infrastructure engineer named Dana must decide where to run a fleet of unattended bots that join Zoom sessions on machines with no monitor or sound card. She could use Windows, Mac or Linux hosts.

The Zoom plugin's video-sdk/linux skill compares the platforms for the Zoom Video SDK. It rates headless support, meaning running without a display, as excellent on Linux with Docker and limited on Windows/Mac.

Choosing Linux brings two requirements. PulseAudio is required for audio on Linux, whereas audio is native on Windows/Mac. Virtual devices are required for headless use on Linux, whereas they are optional on Windows/Mac. The skill gives the reason for the second point: Docker and headless environments have no audio devices. Its remedy is a virtual speaker and mic on the session context:

```cpp
session_context.virtualAudioSpeaker = new VirtualSpeaker();
session_context.virtualAudioMic = new VirtualMic();
```

Dana picks Docker on Linux and adds PulseAudio to the image.